This `gh api` command for the GitHub CLI extracts the severity counts from a `Claude Code Review` check run, which Code Review, Claude's managed pull request review service, posts on GitHub. Replace `CHECK_RUN_ID` with the run's ID:

```bash
gh api repos/OWNER/REPO/check-runs/CHECK_RUN_ID --jq '
  (.output.text | split("\n") | first
 | scan("^<!-- code-review-severity: (.*) -->$")[0] | fromjson)?
  // error("no severity line")'
```

It prints a JSON object with alphabetically ordered keys, such as `{"nit": 1, "normal": 2, "pre_existing": 0}`. Adding `| .normal` just before the closing single quote narrows the output to the number of Important findings.